The general counsel of a logistics firm has installed the Employment Counsel plugin (`employment-legal`) from Anthropic's claude-for-legal repository. He has used it for termination reviews and policy drafting. Now an allegation about a warehouse supervisor has reached his desk, and he wonders which part of the plugin fits this moment.

The match is the `investigation-open` skill. Its description names the trigger directly: "Use when a complaint or allegation comes in and the attorney needs to stand up a privileged investigation workspace." Both halves apply to him. An allegation has arrived, and he is the attorney who has to set up the workspace.

He runs `/employment-legal:investigation-open` with a brief description of the allegation. The skill then runs intake, generates the sources checklist and creates the persistent investigation log for the new matter.